A team picking a container image for a new service that will call the Claude API should check the Python version in the image first. Anything from 3.10 upward qualifies, while a 3.9 image falls below the requirement of the Anthropic Python SDK. With a suitable interpreter in place, one build step adds the library, whose package name on pip is `anthropic`:

```bash
pip install anthropic
```